A developer who wants C++ code for sending and receiving chat messages inside a Zoom meeting on Windows can find a worked example built on the Zoom Meeting SDK. The file is `skills/meeting-sdk/windows/examples/chat.md`, part of the meeting-sdk skill. That skill belongs to a Claude plugin meant for planning, building and debugging Zoom integrations: the partner-built Zoom plugin, published in the anthropics/knowledge-work-plugins repository on GitHub.